**Q: Is there a cap on simultaneous logins in Claude for Government? Will it block me if I go over?**

There are caps, but going over one costs you an existing session. You can have up to six active sessions in each Claude application, such as Claude Desktop, and up to three browser sessions in total. If a new sign-in goes over one of these limits, Claude for Government ends your session of the same kind that expires soonest. A fourth browser sign-in, for example, ends whichever of your browser sessions was closest to expiring. The choice is based on expiry time, and sessions of a different kind are not the ones selected.